# Onboarding memo: which of our four Claude workloads use fallback credit

New teammates often ask where to add credit-token handling. Fallback credit makes it cheaper to retry a refused request on a different model: the refusal hands back a token, and the retry that presents it is billed as if the conversation had been on that model all along. The feature is a Messages API beta on select models, and it concerns only code that performs its own retry. One of our four workloads qualifies.

**Support chat (uses it).** This service calls the Messages API and has custom retry logic. It sends the `fallback-credit-2026-07-01` beta header on both calls and copies `fallback_credit_token` from the refusal onto the retry. That retry leaves `fallbacks` unset, since a request carrying the token can't set it.

**Nightly classification (doesn't).** These jobs run through batch processing. Batches don't hand out tokens on refusals, and they don't redeem tokens either.

**Research agent (doesn't).** It runs on Managed Agents, where fallback credit is not available. A refused turn there follows the refusals-and-fallback guidance instead.

**Report writer (doesn't).** Its requests turn on `resumption` for Resumable Messages. A refusal on such a request comes back with `null` in `fallback_credit_token` and `null` in `fallback_has_prefill_claim`, so there is nothing to copy. A request with `resumption` on also can't send `fallback_credit_token`. The saving isn't lost, because the resumption token gives the same credit when the request is retried on another model.

If you start a new Messages API service and need no custom retry logic, use server-side fallback or client-side fallback. Each applies the credit without token-handling code from you.